Guesswork decided where a developer flagged reusable text in the prompts of her airline crew-scheduling agent on the Claude API. One flag sits just below a line holding the current time, and the bill has barely moved.

Those flags are the `cache_control` markers that configure prompt caching, and they should not be improvised. Placement rests on the prefix-match invariant, on classifying inputs by how stable they are, and on known breakpoint patterns and anti-patterns. The cacheable prefix is input that is shared and byte-stable across requests, so dynamic content above a breakpoint, like her timestamp, breaks the cache.

She sorts inputs by stability, moves the time below the static material, and adopts the robust shape for agent loops: one explicit breakpoint on the static prefix plus top-level automatic caching for the growing tail. She also avoids switching models mid-conversation, because caches are per-model.